**When a linked customer runs into a spending limit**

A customer billed through Claude Platform linked billing (beta) can be stopped by an app-specific spend cap, an organization-wide monthly spend limit, or their credit balance. Someone there with the Admin or Billing role should open Linked platforms, Spend limits and Billing in the Claude Console, since the Claude API doesn't name the one at fault. An app-specific cap takes the place of the default cap for all linked platforms. On `/v1/messages`, all three cases return this `402`:

```json
{
  "type": "error",
  "error": {
    "type": "billing_error",
    "message": "...",
    "details": {
      "error_code": "linked_organization_spend_limit_reached"
    }
  }
}
```